**Q: I'm reading a grid from the corporate-legal tabular-review skill. I take `not_present` to mean the clause is missing and `unclear` to mean there's language but it's murky. Have I got that right?**

Yes, that is how the tabular-review skill in Anthropic's claude-for-legal repository defines them. `not_present` means the document was read and the clause is not there. The skill has Claude use it only when confident that the subject matter isn't addressed. `unclear` means something is there but Claude can't classify it confidently. The cases the skill lists for `unclear` are ambiguous drafting, a partial clause and conflicting provisions. A contract with two provisions that conflict on assignment would therefore be marked `unclear`, while a contract that never addresses assignment would be marked `not_present`.